Three founders run a recipe-planning app on the Claude API. They want a simple script that records their organization's Claude events, and the one writing it wonders whether they qualify, since they have a single developer account and no larger company structure above it.

What they have is a standalone Claude Console organization, meaning one with no parent organization. It is not part of a Claude Enterprise tenant, and for the Compliance API it uses Admin API keys.

Claude Console customers get programmatic access to the Activity Feed, the organization's activity events. The script sends `GET /v1/compliance/activities` to `https://api.anthropic.com`, passes an Admin API key carrying the `read:compliance_activities` scope in the `x-api-key` header, and sets `anthropic-version`, for example to `2026-10-21`. The content endpoints for chats, files, projects, and sessions serve Claude Enterprise data only, so they fall outside this setup.